Four reviewer agents handle bulk app submissions for a plugin marketplace. One is being retired, and the developer searches for a "remove one entry" operation.

With Claude Managed Agents (beta), removal means resending the list. An `agents.update()` that sends a `multiagent_20261001` block to an agent already holding that type is merged level by level, but a `predefined_agents` list that is sent replaces the stored list. To drop one reviewer from `workflows.predefined_agents`, the agents available to dynamic workflow runs, she sends the three that remain. Sending just one entry would leave a list of one.

A second exception matters when toggling. A member sent with a `type` other than the stored one, such as `workflows` going from `disabled` to `enabled`, is replaced whole. Its `inline_agents` and `predefined_agents` must travel in that same update. Each object she sends also needs its `type`.